**Formatting that happens after every edit**

After each Claude Code session, Tomás runs the formatter by hand on his web agency's site code, then types "done for today" into the team's Slack channel. On busy days he forgets one or both.

Neither chore requires judgment, and both should happen identically each time, so both suit hooks. A hook is an action that Claude Code runs when a lifecycle event occurs, without Claude choosing whether to run it. Tomás can attach formatting or linting to the `PostToolUse` event so that it follows edits, and he can add a second hook that posts the Slack message when a session ends.

Other jobs of the same kind include logging, notifications, and blocking unsafe commands, such as rejecting `rm -rf /`. Steps that Claude must reason about belong in a skill instead.